How long will it take to update 360 Slack channel settings? A capacity planner at a parcel-locker company needs an estimate before scheduling the job.

The Claude Tag API, a beta available to Claude Enterprise organizations only, gives each organization two budgets that allow a burst and then refill steadily:

| Budget | Requests | Burst | Refill |
| --- | --- | --- | --- |
| Reads | Every `GET` | 120 | 2 per second |
| Changes | Every `POST` and `DELETE` | 60 | 1 per second |

From a full change budget and with no other traffic, 360 writes take roughly five minutes: 60 fit in the burst, and the remaining 300 go at one per second. Other traffic matters, because all of the organization's keys share both budgets, so a second key adds no capacity. The organization's other Admin API limits are separate and don't enter the estimate.